**`subscriptions/listen` on MCP Streamable HTTP**

`subscriptions/listen` is the request that opens a long-lived notification stream in the Model Context Protocol (MCP), revision 2026-07-28, over Streamable HTTP. The server's response is a Server-Sent Events (SSE) stream that stays open and delivers the change notifications the client opted in to, such as `notifications/tools/list_changed` or `notifications/resources/updated`. Request-scoped notifications like `notifications/progress` and `notifications/message` do not appear there. They flow only on the response stream of the request they relate to.